After a season of letting its agent reschedule lessons on its own, a ski school decides that an instructor should confirm each action. The agent is already deployed on Claude Managed Agents on Amazon Bedrock (beta), so the change is an update with a verification pass.

The permission policy `{"type": "always_ask"}` makes every call wait for approval. The developer applies it this way:

1. Read the agent. Update it with `{"type": "always_ask"}` on the toolset and on each per-tool `configs` entry that shows another policy.
2. Read the agent back. If any entry still shows another policy, update again with `{"type": "always_ask"}` on that entry.

Each of these updates replaces `tools`, so both must resend everything the school wants to keep, including entries that disable tools. Sessions that already exist aren't reached by the update and need to be archived and started again.